**What an organization can enforce in Claude Code**

Organizations deciding how to govern Claude Code choose from several administrative controls, and permission rules and sandboxing are two of them. A separate question is which external MCP servers users may connect, since by default anyone running Claude Code can connect any server they choose, and Anthropic doesn't security-audit or manage any MCP server. The control that answers this question is MCP server restriction, which sits alongside permission rules and sandboxing in the set of controls available to administrators and works through managed configuration files, allowlists and denylists.